Priya is building a small internal admin tool in Go for her company. It needs to cover staff course sign-ups, integrations, requests for new integrations and telemetry setup. She keeps typing `client.Organization` and guessing at names, and she wants to know where these calls live.

The Anthropic Go SDK (anthropic-sdk-go) groups them under `client.Beta.Organization`, because they are organization-level beta resources. The five she needs are `Academy`, `Connectors`, `ConnectorRequests`, `ConnectorRequestBlocks` and `TelemetryDestinations`. Each method on them takes a `context.Context` as its first argument, returns a result together with an `error`, and calls an endpoint under `/v1/organizations/`.

With an existing SDK `client` and a context `ctx`, one of these calls looks like this:

```go
var params anthropic.BetaOrganizationConnectorListParams
page, err := client.Beta.Organization.Connectors.List(ctx, params)
// GET /v1/organizations/connectors
```